**Q: What sort of attribution results does Common Room's roi-attribution skill consider worth turning into a segment?**

The skill, which belongs to Common Room's partner-built plugin for Claude, gives two examples. The first is "accounts that opened opps after the Job Change play", where opps are opportunities and a play is itself a Common Room segment. That list serves as a lookalike seed for prospecting. The second is "accounts the team sequenced that never opened one", meaning accounts the reps put into sequences without an opportunity following. That list serves as a re-engagement list. One example captures accounts where a deal appeared and the other captures accounts where none did, and the skill treats both as lists worth acting on and offers to save them.